**Q: I came across a YouTrack entry in the Claude marketplace. What does it actually let Claude do?**

The YouTrack plugin, listed in the Claude marketplace with the tagline "Plan and track work in YouTrack," connects Claude to YouTrack. Once the two are connected, Claude can find and summarize issues, and it can create and update work. It can also manage the details attached to that work: assignees, links, tags and comments. Time logging is included as well. Beyond issues, the plugin reaches YouTrack's knowledge base, where Claude can search articles or update them.